The key holder in Enterprise Frontier Safeguards (EFS) has the power to revoke the key, and the revocation covers the traffic that uses that key. A platform, meaning a business that serves customers with Claude, can revoke a key it holds. A customer who holds a key of their own can revoke that one. Because a customer-held key is optional in EFS, a customer with their own bucket gains this ability only by holding the key too.